**"Dreaming with a dynamic workflow" (Claude Cookbook, November 2026)**

"Dreaming with a dynamic workflow" is a Claude Cookbook recipe by Brad Abrams that builds a small working dream for agents. The dream is a Claude Managed Agents dynamic workflow that reads finished sessions and distills them into a wiki-style memory store. Future sessions mount that store read-only, so they can consult it without changing it. The workflow can run every night from cron. The recipe is listed under Claude Managed Agents and Agent Patterns.